**Inspecting a local stdio server from the terminal**

Suppose a Model Context Protocol server uses the stdio transport and starts with `node build/index.js`, and you want to explore it interactively in a terminal. One `npx` command does this by naming the server's command as an ad-hoc target:

```bash
npx @modelcontextprotocol/inspector --tui node build/index.js   # with an ad-hoc stdio server
```

What opens is the MCP Inspector TUI, the Inspector's terminal client, selected by `--tui`.